**Initializing a Model Context Protocol server in Python**

The top of a Python MCP server file has to bring a server object into existence. With the Python MCP SDK 2.4.0 or higher, a server named "weather" at version "1.0.0" takes one import and one constructor call:

```python
from mcp.server import MCPServer

mcp = MCPServer("weather", version="1.0.0", subscriptions=False)
```

The same file pulls `CallToolResult`, `TextContent` and `ToolAnnotations` from `mcp.types`, whereas `ToolError` has the longer path `mcp.server.mcpserver.exceptions`. The class doing the initialization is `MCPServer`, found in `mcp.server`.